The SKILL.md file of `prior-auth-review-skill`, found in Anthropic's anthropics/healthcare repository, states a value proposition with two numbers. The first claim is that the skill reduces prior authorization (PA) review time from 30-60 minutes to under 5 minutes. The second is that it enables auto-approval for 40-60% of clear-cut cases. Both figures are the file's own claims, and the skill's README adds that its recommendations are drafts requiring human review.